A team lead reviews a Claude Code session in which several actions were refused with the words `it isn't about the action itself`. She expects these refusals to add up until automatic approvals pause, as she remembers from an earlier release.

These are auto mode denials of a particular kind. A separate API safety check blocked the request to auto mode's classifier, the model that evaluates actions, because of earlier conversation content. Denials with this cause don't count toward auto mode's pause thresholds.

Her memory matches older behavior. Before v2.1.225, Claude Code counted these refusals toward the pause thresholds and returned the same rejection message as a genuine classifier block.

The action is still denied, and retrying won't clear it. Her options are a different permission mode in an interactive session or a fresh conversation without the triggering content.